A maintainer has just added a new tool to the shared merchant core and wants a quick check, on a build machine with no API key, that the SDK version of the agent still matches.

The test suite for `merchant_agent_sdk` in Anthropic's anthropics/commerce-agents repository answers that:

```bash
pytest merchant-agent/runtime-agent-sdk/tests
```

It calls the registered tools in-process with a scripted client, so it needs no credentials. The suite also makes two comparisons: the registered tool surface against `merchant_agent.tools.registry`, and the analysis subagent's tools against `ANALYSIS_READ_TOOLS`. According to the package's README, these checks mean the package cannot drift behind the core, which is the mismatch the maintainer is looking for.